Giving Claude a bash tool or a text editor tool through `client.messages()`, the non-beta path of the Claude API Java SDK, draws on a single package. `com.anthropic.models.messages` has the tool classes `ToolBash20250124` and `ToolTextEditor20250728`, other `Tool*` classes, and the blocks `ToolUseBlockParam` and `ToolResultBlockParam`. On `client.beta().messages()` the naming changes: tool classes start with `BetaTool` and are found in `com.anthropic.models.beta.messages`.

```java
// non-beta tool use: Tool* classes and block params
import com.anthropic.models.messages.*;

// beta endpoint: BetaTool* classes
// import com.anthropic.models.beta.messages.*;
```